# Troubleshooting: an MCP client finds authorization metadata on some servers only

**Applies to:** Model Context Protocol (MCP) clients, specification version 2026-07-28.

**Symptom.** The client locates the Protected Resource Metadata document (the RFC 9728 document that names a server's authorization servers) for certain MCP servers, but stops at `HTTP 401 Unauthorized` for others.

**Background.** A server is obliged to offer just one of two discovery mechanisms: a `resource_metadata` URL in the `WWW-Authenticate` header of its `401 Unauthorized` responses (RFC 9728 Section 5.1), or a well-known URI. A client is obliged to support both, so a client that handles only one can fail against a fully conforming server.

**Check 1: Is the 401 handled?** Clients must be able to parse `WWW-Authenticate` headers and react appropriately to a 401 from the MCP server. Look for code that treats the status as a generic failure and discards the headers.

**Check 2: Does the header win?** When the parsed header contains `resource_metadata`, the client must use that URL.

**Check 3: Is there a fallback?** Without that URL, the client must build and request the well-known URIs itself. A server may host the document at its MCP endpoint's path or at the root, and the required order is path first, root second. For an endpoint at `https://example.com/public/mcp`:

1. `https://example.com/.well-known/oauth-protected-resource/public/mcp`
2. `https://example.com/.well-known/oauth-protected-resource`

A client that requests only the root misses servers that publish at the endpoint path, and one that gives up after the first URL misses servers that publish at the root.